**Setting up prompt caching for a Claude browser agent. Do batches have their own rules for cache breakpoints?**

The browser use tool (`browser_toolset_20260801`) on the Claude API has no separate definition for this. Where a cache breakpoint inside a batch takes effect is described by the `cache_control` entry among the computer use tool's parameters.

Batches, meaning turns with several member calls, inherit the computer use tool's contract in general, including one `tool_result` for every `tool_use` in the next `user` message. Two things differ. The browser halt text for skipped calls is `Not executed: an earlier action in this turn failed.` A successful result's `content` also follows the browser member rules, under which tab-management results are exactly one `browser_state` block.